A student who arrives late to Omar's online study hall should see the classmates who already have cameras on. The Zoom plugin's Zoom Video SDK for Web example handles people who were in the session first with a separate function. It pauses 500 ms so that all participants are loaded, fetches them with `client.getAllUser()`, and attaches video for each one whose `bVideoOn` is true, skipping the current user.

```javascript
async function renderExistingParticipants() {
  await new Promise(resolve => setTimeout(resolve, 500));

  const users = client.getAllUser();
  const currentUserId = client.getCurrentUserInfo().userId;

  for (const user of users) {
    if (user.bVideoOn && user.userId !== currentUserId) {
      const element = await stream.attachVideo(user.userId, VideoQuality.Video_360P);
      document.getElementById(`video-${user.userId}`).appendChild(element);
    }
  }
}
```

Omar needs a page element with the ID `video-` plus the user ID for each classmate, since the code appends each video there.